If no spans for Claude API requests are showing up from an application built on the Anthropic Python SDK, check whether the application has registered a tracer provider. Span emission is tied to that registration: with a provider registered, every request the SDK sends yields its own span, which can then be delivered to an observability platform. The standard behind this tracing support is OpenTelemetry, so the provider to register is an OpenTelemetry tracer provider.